**Q: I figured I'd skip Fable 5 and jump my Claude Mythos Preview sessions straight to Fable 5.2, since newer models read older thinking. Any catch?**

Yes: that jump loses the reasoning. Thinking blocks, which hold a model's reasoning from earlier turns, survive a move from Claude Mythos Preview only when the destination is Claude Fable 5 or Claude Mythos 5. On any other model, Fable 5.1 and Fable 5.2 included, the API drops them and the model answers without that reasoning.

Fable 5 and Mythos 5 also read blocks from Claude Opus 5, though that relationship runs one way. Opus 5 can't read blocks from Fable 5 or Mythos 5. In each unreadable case, the dropped blocks aren't billed and cause no error.